Before approving a design, an infrastructure architect named Hana wants one thing settled. If the team's agent saves notes between sessions, who runs the storage, and who decides how long-lived it is?

With the memory tool on the Claude Developer Platform, the developer does. The memory tool is the file-based feature that lets Claude store and consult information outside the context window, and it operates entirely client-side through tool calls. Claude issues tool calls to create, read, update, or delete files in a memory directory, and the developer manages the storage backend behind that directory.

Anthropic says this arrangement gives developers complete control over where the data is stored and how it is persisted. For Hana's review, it means the backend is a component her team chooses and operates in its own infrastructure.